An archivist named Bilal is building a helper for a catalogue program whose window has two panes. The long record list on the right has to move while the left pane stays put, and he wonders how to say where on screen the movement should happen.

The computer toolset in the Claude beta Messages API has a `scroll` action for this, with input type `BetaComputerScrollInput`. It scrolls the screen at a specified (x, y) pixel coordinate. If `coordinate` is omitted, it scrolls at the current cursor position instead. To aim at the right-hand list, the input names a point inside it:

```json
{"coordinate": [900, 400], "scroll_direction": "down", "scroll_amount": 5}
```

Bilal had considered paging keys, but the action's description rules them out: "Do NOT use PageUp/PageDown to scroll."